**If I leave the region out of Python's `AnthropicBedrock` client, it falls back to `us-east-1`, right?**

That's the TypeScript client's fallback, not Python's. When you call Claude on Amazon Bedrock from Python and omit `aws_region`, the client looks for a region in this order:

1. The `AWS_REGION` / `AWS_DEFAULT_REGION` environment variables.
2. The region configured for your boto3 session or AWS profile, including `~/.aws/config`.

If neither step yields a region, the SDK raises `ValueError` instead of picking one for you. To skip the lookup, set the region yourself:

```python
from anthropic import AnthropicBedrock

client = AnthropicBedrock(aws_region="us-west-2")
```

The value of `aws_region` determines which AWS region the request goes to.